Separating two trust levels takes two deployments when you host the Claude Managed Agents service yourself; an extra workspace and environment is not enough. You also take over work that Anthropic does when it runs the service, such as spotting unusual usage, hosting memory stores and keeping the server secure. Apart from these two changes, self-hosted Managed Agents follows the self-hosted sandboxes security model.